Before applying instructions about tools, skills, files or sessions to an agent hosted through Amazon Bedrock, find out which platform those instructions assume. The general guides for Claude Managed Agents assume the Claude API. The Amazon Bedrock beta behaves differently in places: web search and web fetch are unavailable in the agent toolset there, and MCP servers are named by ARN instead of by URL. Checking what differs on Amazon Bedrock comes ahead of following any of those guides.